A graduate student cares mostly about dosing rules, so he tries to generate the treatment chapters of a trial plan before the opening chapters exist.

Step 3 of the clinical-trial-protocol skill in Anthropic's anthropics/healthcare repository builds on the protocol foundation from Step 2, so Claude checks for it first. If `step_2_status` in `waypoints/02_protocol_metadata.json` is not "completed", Claude shows an error saying that Step 2 must be completed first. If the foundation file is missing, the error reads:

```
Error: Protocol foundation file not found.
Expected: waypoints/02_protocol_foundation.md

Please run Step 2 first to create the protocol foundation.
```

A different case arises when the user declines the intervention details. Claude then reports that they were skipped at the user's request, Step 3 is left incomplete, and the user can return to it later.